**The bound-parts digest**

The client-side digest is computed by the application over the three parts of a Claude API request to which preserved thinking binds a thinking block, on models such as Claude Mythos 5.2:

1. the canonical `system`
2. the `tools`, keyed by name
3. `messages` up to each replayed thinking block

Logged with each request, these hashes expose the request at which the prefix changed. They work without `anthropic-thinking-prefix-mismatch`, a response header that Anthropic has not published and that may change or stop without notice.